A fiction writing workspace sometimes sees a request declined. Its Java backend detects these cases by searching replies for phrases like "I can't", and the logs say nothing useful about the reason.

The Claude API signals a refusal through the stop reason and supplies structured detail alongside it. In the Claude Java SDK, when `response.stopReason()` equals `Optional.of(StopReason.REFUSAL)`, the response includes `stopDetails()`. It is read with `.ifPresent(...)`, and its two parts, `category()` and `explanation()`, are each Optionals that need unwrapping too:

```java
if (response.stopReason().equals(Optional.of(StopReason.REFUSAL))) {
    response.stopDetails().ifPresent(details -> {
        details.category().ifPresent(category -> System.out.println("Category: " + category));
        details.explanation().ifPresent(explanation -> System.out.println("Explanation: " + explanation));
    });
}
```

With this check the workspace can drop its phrase matching and log the category and explanation whenever they are present.